Planning a first report on a consumer hardware maker, a sector head wants to see how the visuals will be spread across topics and which ones are extras. Task 4 of the initiating-coverage skill in Anthropic's financial-services repository groups its 25 required charts by number. Investment Summary has chart 01. Financial Performance has 02, 03, 04, 10, 11, 12 and 14. Company 101 has 05 through 09, 15 and 16. Competitive/Market has 17 and 18, Scenario Analysis has 13, and Valuation has 28 through 34. Ten optional charts, numbered 19-27 and 35, cover subjects such as customer acquisition, unit economics and product roadmap. Adding 1-10 of them brings the total to 26-35 for greater visual density.